`provider_config.aws`, in the Anthropic Terraform provider's `anthropic_beta_external_storage` resource, takes three strings. `account_id` is the 12-digit ID of the AWS account that owns the bucket. `bucket_name` is written without `s3://` and has 3 to 63 lower-case letters, digits and hyphens, starting and ending with a letter or digit. `region` is the bucket's AWS region; activation fails if Anthropic can't use buckets in that region.

```terraform
resource "anthropic_beta_external_storage" "example_beta_external_storage" {
  provider_config = {
    aws = {
      account_id  = "111122223333"
      bucket_name = "acme-safety-retention"
      region      = "us-east-1"
    }
  }
}
```